Refreshing a customer's tokens puts the earlier access token on a short clock. In Linked billing, part of the Claude Platform OAuth beta, it is rejected within a few minutes, so an agent that still holds it needs the replacement from its sandbox's credentials file. A client can recover by reading that file again and sending the call with the new token, though with the Anthropic C# or TypeScript SDK alone the call fails instead. The rejection arrives as a `401`.